Doppel's self-healing loop, the process that diagnoses phishing detection failures and proposes fixes, ran on Claude Opus until the company moved it to Claude Fable in November. Anthropic's case study on Doppel quotes Victor Luo, a Machine Learning Engineer at the company, on the choice: "Claude is a strong fit for the work that requires deep reasoning and cybersecurity judgment." Luo says that in the loop this means understanding why a detection failed and turning that insight into an improvement that works.